Two teams at a design agency track their work differently: the account managers keep tasks in Asana, and the developers use Linear. Mei, who coordinates both, wants to know which of the two Anthropic's Operations plugin can connect to.

Both products appear in the project tracker category of the plugin, which is published in the knowledge-work-plugins repository. Its files write this category as `~~project tracker`, a placeholder for whatever tracker the user connects. The included servers are Asana and Atlassian (Jira). Linear, monday.com and ClickUp are listed as other options. So Asana comes as an included server, while Linear is an alternative that Mei would connect herself through an MCP server. The plugin allows this because it describes workflows by category: `.mcp.json` pre-configures specific MCP servers, but any MCP server in the category works.